Eleni, a data analyst in Athens, keeps a Greek keyboard layout active most of the day. While setting up a Control shortcut for Claude Code, she wonders whether to type the Greek character her keyboard produces or the Latin letter.

The Latin letter is the right one. In Claude Code's keybindings file, `~/.claude/keybindings.json`, the key names of Ctrl shortcuts are written as Latin characters even when the active layout types something else. For the `Chat` context, the main chat input, her entry reads:

```json
{
  "bindings": [
    {
      "context": "Chat",
      "bindings": {
        "ctrl+e": "chat:externalEditor"
      }
    }
  ]
}
```

Whether the keypress matches under a non-Latin layout also depends on her terminal. If it uses the Kitty keyboard protocol and reports the key's US-layout position, Claude Code matches by that position. Otherwise it matches whatever the terminal sends.